**Naming a choice in a "Reply with" picker**

In a help-desk product for hotels, front-desk staff choose who answers a guest message from a dropdown titled "Reply with". The list holds "Me" and "Duty manager", and a third, automated option is coming. The developer has been using the placeholder "AI thing" and needs real wording.

That third option runs on Claude Managed Agents, currently in beta. Its branding guidelines leave Claude branding optional, and they supply a label for exactly this control: "Claude Agent" is an allowed name and the preferred one for dropdown menus.

```text
Reply with
  Me
  Duty manager
  Claude Agent
```

The shorter "Claude" is allowed within a menu already labeled "Agents", which this picker is not. The similar-looking "Claude Code Agent" and "Claude Cowork Agent" are not allowed at all.